**`fallback_credit_token` as an object depends on a beta**

`fallback_credit_token` carries a refusal's credit token on a retry to another model. Passing it as an object works only when the request includes the `fallback-credit-2026-07-01` beta. Without that beta, the Claude API responds with the 400 `invalid_request_error` `fallback_credit_token: Input should be a valid string`. Either add the beta to the request, or supply the token as a string.